A find-and-replace that swaps every hostname for the tunnel address is tempting for the developer of a dental-supply wholesaler's orders MCP server, but it would break sign-in from Claude Enterprise. In split metadata for an MCP tunnel, each URL in the authorization server's document takes a hostname suited to its caller, and tunnel hostnames accept connections only from Claude.

Claude's entries use the route's tunnel hostname: `issuer`, `token_endpoint`, `registration_endpoint`, and any revocation or userinfo endpoint. Browsers call `authorization_endpoint`, so it needs a host they can reach. `jwks_uri` and any introspection endpoint remain on a host the MCP server can reach. `S256` stays in `code_challenge_methods_supported`.

```json
{
  "issuer": "https://auth.abc123.tunnel.anthropic.com",
  "authorization_endpoint": "https://sso.example.corp/authorize",
  "token_endpoint": "https://auth.abc123.tunnel.anthropic.com/oauth/token",
  "registration_endpoint": "https://auth.abc123.tunnel.anthropic.com/oauth/register",
  "code_challenge_methods_supported": ["S256"]
}
```